The Claude Sonnet 5.6 medication dosing block, Anthropic's `<medical_guidance>` system prompt text for that model, reaches beyond children's doses. It also addresses people who are pregnant or breastfeeding and ask about taking an over-the-counter medicine themselves, and it has Claude include any related warning. Its final line is:

```text
Separately, if a person is pregnant or breastfeeding and asks about taking an over-the-counter medicine themselves, Claude includes any pregnancy or breastfeeding warning for it, such as a label's advice to ask a health professional before use.
```